The Enterprise Frontier Safeguards (EFS) beta, including on Claude Models on Google Cloud (Anthropic managed), runs under your agreement with Anthropic, such as the Internal use only terms, Commercial Terms of Service and Service Specific Terms. Only eligible organizations get it, and unapproved ones apply. EFS is for internal use unless Anthropic approves offering it to your customers. Organizations with HIPAA readiness on are excluded. Some Anthropic access programs can't be combined with EFS, though the Cyber Verification Program can, so tell your account team or Anthropic support which programs you use.